**A message's `artifacts` field**

`artifacts` in the Claude Compliance API's Get chat messages response lists the versioned documents that the assistant generated or updated in a message, and it can be null. Each entry has an `id` (such as `claude_artifact_abc123`), an `artifact_type` (such as `application/vnd.ant.code`), a `title` and a `version_id`. `artifact_type` and `title` may be null. The content is downloaded using the version ID:

```
GET /v1/compliance/apps/artifacts/{artifact_version_id}/content
```